Tomas, a technical writer, wants to decide for himself which model answers each message. When Claude Fable 5 flags something, he would rather reword it than have another model take over the conversation.

He can turn off automatic model switching, which is enabled by default the first time he selects Claude Fable 5.2, Fable 5.1, or Fable 5:

1. Go to Settings > Capabilities. In Claude Code, go to Config > MODEL & OUTPUT.
2. Toggle "Switch models when a message is flagged" off.

The setting changes what follows a block; requests can still be blocked. With switching off, a blocked request pauses the conversation instead of moving to another model. Tomas can then edit his message and retry on the same Fable model, or manually send the same message to a less capable model.